Noah maintains release tooling and wants a review of a pull request to run from a script, with no one at the keyboard. His script needs output that it can parse and an exit status to act on.

Claude Code's ultrareview can run this way. `claude ultrareview [target]` runs it non-interactively, prints the findings to stdout, and exits with 0 on success or 1 on failure. Adding `--json` produces the raw payload:

```bash
claude ultrareview 1234 --json
```

The default timeout is 45 minutes. If Noah's job needs a different limit, `--timeout <minutes>` overrides it:

```bash
claude ultrareview 1234 --json --timeout 60
```

His script reads stdout for the findings and checks the exit code to learn whether the run succeeded or failed.